WG Member, short for working group member, is a group-level tier in the Model Context Protocol (MCP) project and is separate from the project-wide Member role. A person may be a WG Member without holding Member status, and a Member may lack WG Member standing. Interest groups, which identify and discuss problems, primarily run with Observers, Participants and Facilitators. An interest group may adopt the WG Member tier if its work warrants formal decision-making.